Brief status lines can replace the thinking summary in an app that streams responses from a Claude 4 or later model, so users see what Claude is busy with as it thinks. Three conditions apply together: streaming, the beta header `thinking-display-titles-2026-12-01`, and this display value:

```json
{ "thinking": { "display": "titles" } }
```

With `thinking.display` set that way, the app gets the status lines and not the summary. Anthropic released them in beta on December 21, 2026, under the name thinking titles.